**How is an AI agent different from the chatbots I've been using?**

Anthropic's guide on deploying Claude across an organization draws the line this way. Until recently, most AI tools were conversational: a person asks a question, and the tool provides an output inside a chat window. An agent works from a described outcome instead. It plans the steps, executes them, and delivers something tangible across the person's files and tools.

The guide credits coding agents with paving the way for this shift. It adds that functions beyond software engineering are now transforming their own work by building specialized agents.